# Design note: backend for a session sidebar on the Claude Agent SDK

**Goal.** Give users a sidebar of past agent conversations that they can open, rename, tag and branch.

**Data layer.** The Claude Agent SDK ships the needed functions: `list_sessions()`, `get_session_messages()`, `rename_session()`, `tag_session()` and `fork_session()`, available in Python from `claude-agent-sdk` 0.1.51. All five operate purely on files under `~/.claude/projects/`. Two consequences follow. The backend can serve requests whether the agent subprocess is up or not, and it sees the same transcripts that the Claude Code CLI writes.

**Performance.** One call to `list_sessions()` supplies all the data that the sidebar rows need. It holds up as history grows because it looks at file stats and at slices from the head and tail of each transcript, and does not parse the full files.

**Transport.** Nothing in these functions is tied to a particular UI. A web front end can reach them through FastAPI routes, and an Electron app can call them from an IPC handler.

**Language.** A Python service imports from `claude_agent_sdk`. A TypeScript service uses the package `@anthropic-ai/claude-agent-sdk`, which offers the same session API with camelCase names, for example `listSessions` and `forkSession`.

**Known limit: one machine.** Transcripts are stored on local disk, so a session created on one host is not automatically visible on another. If users must see their history across machines, there are two options:

1. Sync the transcript files between hosts.
2. Index session IDs and messages into a store that we run ourselves.

A single-machine desktop app needs neither.